Before approving an add-on for his lab group, a research software engineer wants to know exactly which operations it makes available to an assistant. A colleague has asked for a citation helper, and he needs the full list of callable functions.

The helper is Scholar Sidekick MCP, a plugin in the Claude marketplace, and it provides six tools:

- `resolveIdentifier` turns a scholarly identifier into structured bibliographic metadata.
- `formatCitation` formats citations in 10,000+ CSL styles.
- `exportCitation` exports references to formats such as BibTeX, RIS and CSV.
- `checkRetraction` surfaces retractions, corrections and expressions of concern.
- `checkOpenAccess` returns open-access status and the best legal landing or PDF URL.
- `verifyCitation` cross-checks a cited title against the resolved record.

The first three tools accept a single identifier or a batch, while the last three check one citation each.